**Q: I keep copy-pasting errors, notebook output and failing tests into Claude Code in VS Code. Are there menu shortcuts?**

Claude Code 2.1.331 (November 23, 2026) added four VS Code entry points:

- **"Add Cell to Chat"**, in the notebook cell menu, attaches a cell with its outputs or error.
- **"Fix with Claude Code"** puts the problem into the chat box. It appears as a quick fix for errors and warnings, and on failed tests in the test peek and the Test Results view.
- **"Add to Chat"** is in the right-click menu of changed files in the Source Control view.
- **"Resolve Merge Conflicts"** is in the editor title of a file with merge conflicts and in the Merge Changes group in Source Control.